**Q: I already opened my pull request on bitbucket.org and have more changes locally. Is Claude Code's `/ship` only for creating new ones?**

It also works when your own pull request is already open for the branch. `/ship` can commit your work and push onto that pull request, though in some cases it doesn't commit your changes.

On bitbucket.org, turn off auto-merge first. `/ship` pushes before Claude reviews the change, so that push could merge before the review.

The behavior differs if the open pull request belongs to someone else: `/ship` itself then doesn't commit or push your work. It also doesn't push for you on bitbucket.org with a Claude API key, a cloud provider, a Claude apps gateway, or a HIPAA-ready organization.